**Extracting text from an `SDKMessage`**

`SDKMessage` is the type of the messages that the TypeScript Agent SDK streams back. Readable text sits in assistant messages, inside content blocks of type `text`. Code checks that `msg.type` is `"assistant"`, filters `msg.message.content` to text blocks, maps each to its `text` and joins them:

```typescript
function getAssistantText(msg: SDKMessage): string | null {
  if (msg.type !== "assistant") return null;
  return msg.message.content
    .filter((block) => block.type === "text")
    .map((block) => block.text)
    .join("");
}
```

The same steps apply to messages from `query()` and from `session.stream()` in the V2 session API, which is in 0.2.x and was removed in 0.3.142.